# Postmortem example: a slow custom tool crashed a Managed Agents client (Python)

**Setting.** In this illustrative incident, a Python service followed dynamic workflow runs in a Claude Managed Agents (beta) session. The agent's threads called a custom tool that looked up parts in a slow catalog.

**What happened.** Custom tools are not executed by the SDK, so the team had written `call_tool(event.name, event.input)` to run the lookup and return text. One lookup finished after the server had archived the thread that made the call. The server refused the answer with a 400, the uncaught `anthropic.BadRequestError` escaped the event loop, and the service stopped following runs that were still open.

**Fix.** The send now sits in a `try` block:

```python
case "agent.custom_tool_use" if event.evaluated_permission == "allow":
    result = call_tool(event.name, event.input)
    try:
        client.beta.sessions.events.send(
            session.id,
            events=[{
                "type": "user.custom_tool_result",
                "custom_tool_use_id": event.id,
                "content": [{"type": "text", "text": result}],
            }],
        )
    except anthropic.BadRequestError as error:
        print(f"Answer to {event.name} refused: {error.message}")
```

A refused answer is logged through `error.message`, and the loop moves to the next event. Errors of any other type are not caught and still propagate.

**What was already correct.** The branch used the fields of `agent.custom_tool_use` properly. `name` and `input` say which tool to run and with what arguments, `id` is echoed as `custom_tool_use_id`, and the guard on `evaluated_permission` keeps `call_tool` from running for anything other than `"allow"`. The answer travels through `client.beta.sessions.events.send`, which takes the session ID and an `events=[...]` list. That is the same call that delivered the original task as a `user.message`, and both event types carry `content` as a list of blocks such as `{"type": "text", "text": ...}`.